**Tool clearing is on, yet one background export call and its output never leave the prompt. Bug?**

Probably not, if you answered that call with `status: "running"`. Async tools on the Claude API let you respond to a tool call that way, and the `clear_tool_uses_20250919` context editing strategy exempts such calls. It never clears the call, and it never clears any of that call's results, even after the call has ended. The call's tokens stay in the prompt.

Account for those tokens when you estimate how much space tool result clearing can recover, because completion of the export does not make it eligible for clearing. Context editing is a beta feature enabled with the header `context-management-2025-06-27`.